The launch-your-agent skill names delivery connectors openly when a founder asks for a Claude Managed Agents agent to deliver by Slack, email or similar. It states the guardrail, which is drafts-only output plus an `always_ask` gate. Slack and email both take real setup (an app, OAuth or webhook, plus a vault), so the skill defaults to mocking the connector in v0, the first version, and wiring it for real in v1. If the founder wants it wired now, the skill does that after pulling the latest connector docs.